**Environment (Claude Desktop, Code tab)**

In the Code tab of the Claude Desktop app, which is where Claude Code runs in Desktop, the environment is a choice you make when starting a session. It determines where Claude executes and how you connect to it. Four options exist: Local, Cloud, SSH and WSL. The WSL option is for Windows only. Each conversation in the Code tab is a session, and you pick its environment in the environment selector before sending the first message.